The operations manager at a veterinary-scheduling startup is setting permissions for the area where its Claude-powered reminder service runs. She wants a bookkeeper to have the billing role there but finds that she cannot hand it out.

In a Claude Platform workspace, which separates one project's API usage within an organization, members with the organization user or developer role can be assigned one of four roles:

- Workspace Admin
- Workspace Developer
- Workspace Limited Developer
- Workspace User

Workspace Billing is missing from that list because it cannot be assigned manually. A member inherits it by holding the organization `billing` role. To give the bookkeeper that role, the manager changes their organization role to `billing`. The change reaches beyond the reminder service, since a member promoted to billing gains automatic access to all workspaces.